**Two reviews of Auto mode actions and their announcement names**

An Auto mode action in Claude Desktop on 3P can be reviewed in one of two places. The model provider can review it at the session's request, or, until February 16, 2027, Claude Code can review it with its own built-in safety check when the provider doesn't. Announcements about the ending of that built-in check label the provider's review "server-side checks" and call Claude Code's check "client-side checks".